Code Mode in Claude Code has Claude write JavaScript that calls tools, and Anthropic lists three things that this code can do. It can call MCP tools, it can use one result in the next call, and it can return only the part that Claude needs to read. The last ability is what trims tool output. Code Mode is an experimental opt-in announced on November 12, 2026, and it works with Claude Opus 5.5, Claude Sonnet 5.5, Claude Haiku 5.5, or Claude Fable 5.2.